The value-creation-plan skill in Anthropic's anthropics/financial-services repository supplies a KPI (key performance indicator) dashboard template with columns for current value, Year 1 target, owner and reporting frequency. Revenue is owned by the CEO. EBITDA, EBITDA margin and cash conversion are owned by the CFO. New customer wins and net retention are owned by the CRO, and employee turnover by the CHRO. Every KPI is reported monthly apart from new customer wins, which is reported weekly.